**Q: I've had `"teammateDefaultModel": "sonnet"` in my Claude Code config for ages, but the Default teammate model row vanished from /config. Is the key still doing its job?**

No. Claude Code v2.1.234 removed `teammateDefaultModel` together with its `/config` row, **Default teammate model**. On current versions, setting it has no effect.

Through v2.1.233 it was a global config key in `~/.claude.json` that chose the model for agent team teammates when your prompt didn't name a model for them. It accepted a string or `null`: a model alias such as `"sonnet"`, a full model ID, or `null` to follow the lead's model. It was unset by default. If you run v2.1.234 or later, your `"sonnet"` value no longer influences which model those teammates use.